A software engineer who studies multi-agent designs starts a hard proof attempt and notices that his own Claude Code session never works through any mathematics. He wonders who is doing the thinking.

This is how the siege skill of Anthropic's math-proof plugin is designed. It makes the Claude session the orchestrator, which neither does the mathematics nor judges it. Judging belongs to fresh `math-proof-judge` subagents, one per step. Reasoning belongs to fresh `math-proof-worker` or `math-proof-worker-deep` subagents, one per query, a query being one self-contained question written by the judge. The round number fixes which of the two worker types is used: from the escalation round `ESC_ROUND` on, if the loop is still running, every worker is a `math-proof-worker-deep`. The orchestrator launches a new subagent for every judge step and every worker.